**For a debug endpoint, I'd like to print an inventory of whatever a given Managed Agents session has attached. Which arguments does the Go call need, and what comes back?**

Use `client.Beta.Sessions.Resources.List` from the Anthropic Go SDK. It takes three arguments: a context, the session ID and an empty `anthropic.BetaSessionResourceListParams{}`. The session ID is positional, so nothing goes inside the struct. The result has a `Data` field with an entry for each resource on the session, such as an attached file, and every entry gives that resource's `ID` and `Type`.

```go
listed, err := client.Beta.Sessions.Resources.List(ctx, session.ID, anthropic.BetaSessionResourceListParams{})
if err != nil {
    panic(err)
}
for _, entry := range listed.Data {
    fmt.Printf("%s (%v)\n", entry.ID, entry.Type)
}
```